Six design workflows can be started on demand with a slash command, rather than waiting for Claude to apply its knowledge automatically. For feedback on a design the user types `/critique`, and for design system work, `/design-system`. Developer specs come from `/handoff`, interface text from `/ux-copy`, accessibility audits from `/accessibility`, and synthesized user research from `/research-synthesis`. Together they make up the command set of Anthropic's Design plugin, found in the `anthropics/knowledge-work-plugins` GitHub repository.